A legal-research startup already runs its long-form drafting on a Claude 4.7 model and wants a faster model to route incoming questions to the right practice area. An engineer choosing Claude Haiku 5.5 for the router wonders whether it cuts text into tokens, the units that requests are counted in, the way the drafting model does or the way the older Claude Haiku 4.5 did.

Claude Haiku 5.5 sides with the drafting model: it uses the newer tokenizer shared by Claude 4.7 and later models. Compared with Claude Haiku 4.5, that tokenizer yields approximately 30 percent more tokens for identical text, with the exact increase depending on the content.

Routing is among the high-volume, latency-sensitive jobs Claude Haiku 5.5 is built for. Any token figures left over from a Claude Haiku 4.5 prototype should be recounted.